**The `revoked_connection_ids` response field**

`revoked_connection_ids` lists the connections that a request to the Claude Platform OAuth (beta) revocation endpoint, `https://auth.claude.com/v1/oauth/revoke`, ended. It comes with HTTP 200:

```json
{
  "revoked_connection_ids": ["ocon_01HV9Z"]
}
```

The list is empty when the token or ID is unknown or belongs to another app, when the connection has already ended, or when the request ended a token but no connection. The response doesn't say which case applied.